**Q: Does the Code w/ Claude patent-law session really claim patent work is changing faster than other professions?**

Close to that, though its wording is about how radical the change is. The description of "Where code meets court: AI at the legal-technical frontier," a session at Code w/ Claude 2026, says patent law requires research across millions of documents and comprehension of technically intricate new inventions at once. It names two results of that combination. One is "a profession undergoing more radical change than any other." The other is a wealth of engineering problems at the frontier of what is possible with large language models (LLMs). Both statements are the session description's own assessment of the field.